# Questions and answers on provenance in commerce-agents

In the reference shopping and merchant agents of the anthropics/commerce-agents repository, provenance is the session's record of ids it has seen, such as the product ids in `seen_products` that come from catalog and order reads. Write gates and UI components both consult it.

**Where is provenance kept?**
It lives on the session state objects, `ShoppingSessionState` and `MerchantSessionState`. `SessionStore` in `examples/demo_common/sessions.py` saves it when the request or turn ends, in a versioned state document stored beside the transcript.

**Does it survive when another process handles the next request?**
Yes. Because it is saved with the session, a request on a different process loads it.

**Can an id lose its provenance?**
It can. Each map retains only its newest `PROVENANCE_CAP` records, a limit applied by `remember` in `commerce_common/types.py`. Once an id has been dropped, the session needs a fresh read of it.

**What happens when a UI component refers to an id the session never saw?**
The id is dropped and reported. After validation, a component's products, orders, metrics or changes are joined from the provenance records, through `run_presentation` in `commerce_common/presentation.py` and the role's `enrichment.py`.

**If an order id has provenance, does it belong to the shopper?**
Provenance does not establish that. The commerce-trust-safety skill, part of the repository's commerce-builder plugin, assigns ownership of an order, ticket or listing to the backend, which checks the authenticated principal against its own store.

**Does provenance show that a record is ready for the next call?**
No. Whether the step a call depends on has taken place is likewise a check the backend makes against its store.